**Reference: WisdomAI Plugin Tools by Leading Verb**

WisdomAI appears in the Claude marketplace as a plugin whose tagline reads "Trustworthy answers from your governed enterprise data." The listing presents it as the enterprise data harness inside Claude, intended for complex analytical questions that need a deterministic, traceable and consistent answer. The listing shows 24 tool names, sorted below by the verb that begins each name.

| Verb | Tools |
|---|---|
| new | `new_chat` |
| cancel | `cancel_chat` |
| create | `create_domain_draft` |
| list | `list_domains_v2`, `list_domain_entities`, `list_domain_knowledge`, `list_domain_metrics`, `list_domain_relationships`, `list_domain_synonym_sets`, `list_domain_tables`, `list_reviewed_queries` |
| get | `get_chat_result`, `get_domain_draft`, `get_domain_entity`, `get_domain_knowledge`, `get_domain_metric`, `get_domain_synonym_set`, `get_domain_table_descriptions`, `get_reviewed_query` |
| delete | `delete_domain_knowledge`, `delete_domain_metric`, `delete_domain_relationship`, `delete_domain_synonym_set`, `delete_reviewed_query` |

The `list` and `get` groups are the largest, with eight names each. Five names begin with `delete`, and the verbs `new`, `cancel` and `create` each begin a single name.

Several names cut across these verb groups. The three chat tools are `new_chat`, `get_chat_result` and `cancel_chat`. The two draft tools are `create_domain_draft` and `get_domain_draft`. Reviewed queries have three tools, one each for list, get and delete: `list_reviewed_queries`, `get_reviewed_query` and `delete_reviewed_query`.

Exact spelling matters in a few places. The tool named for listing domains is `list_domains_v2`, the only name with a version suffix. List tools mostly use plural nouns where the matching get tools use the singular, as with `list_domain_metrics` and `get_domain_metric`, or `list_domain_entities` and `get_domain_entity`. For tables, the pair is `list_domain_tables` and `get_domain_table_descriptions`.